**Do Priority Tier tokens have separate counters in Claude API responses, or must I infer them from the regular ones?**

They have their own. Six headers, which apply to Priority Tier only, split into an input group and an output group:

```
anthropic-priority-input-tokens-limit
anthropic-priority-input-tokens-remaining
anthropic-priority-input-tokens-reset
anthropic-priority-output-tokens-limit
anthropic-priority-output-tokens-remaining
anthropic-priority-output-tokens-reset
```

The suffixes mean the same thing in both groups. A `limit` header states the most Priority Tier tokens of that type allowed within any rate limit period. A `remaining` header counts what's left before rate limiting, rounded to the nearest thousand. A `reset` header gives the RFC 3339 time at which that Priority Tier limit is fully replenished. This mirrors the layout of the standard `anthropic-ratelimit-input-tokens-*` and `anthropic-ratelimit-output-tokens-*` headers.